**Q: Which attributes show an Anthropic federation rule's issuer, label and token permissions?**

The `anthropic_federation_rule` data source in the Anthropic Terraform provider has five read-only strings for this. A federation rule binds an external OIDC identity to Anthropic, and `issuer_id` is the tagged ID of the issuer whose tokens it accepts. `issuer_name` gives that issuer's display name at read time. For labeling, `name` is an admin-chosen slug identifier and `description` is optional free text. Permissions appear in `oauth_scope`, which holds the space-separated OAuth scopes granted on the minted token.

```hcl
data "anthropic_federation_rule" "example" {
  federation_rule_id = var.federation_rule_id
}

output "scopes" {
  value = data.anthropic_federation_rule.example.oauth_scope
}
```

The output is one string, with spaces between the scopes.